A former court clerk, Walter, is labeling a community skill that bundles filing instructions along with some agency guidance. He is unsure how to classify the content for the legal-builder-hub plugin in Anthropic's claude-for-legal repository.

The `freshness_category` field in `SKILL.md` frontmatter accepts four values:

- `regulatory` covers rules, statutes and agency guidance, which move fast.
- `procedural` covers court rules, filing procedures and forms tied to procedure.
- `stylistic` covers house style, formatting templates and clause libraries.
- `stable` covers historical references, bar exam outlines and doctrinal primers that move on the scale of years rather than months.

The plugin's freshness guide tells authors who are unsure to pick the narrower, faster-moving category. Because Walter's skill includes agency guidance, he writes:

```yaml
freshness_category: regulatory
```